**Q: On our Windows SSH host, an allowed folder contains a junction to a directory on another drive. Claude Desktop used to follow it and now refuses. Is that a bug?**

It's intended. For third-party deployments (those using the organization's own model provider), Claude Desktop v5.11492.0 (2026-11-12) changed how `allowedWorkspaceFolders`, the list of allowed folders, works on Windows SSH hosts. Sessions and Claude's file tools began refusing a junction or folder link inside an allowed folder when it leads outside the list. Sitting inside an allowed folder is no longer enough for such a link.

To keep using the junction, add the folder it leads to, in your case the directory on the other drive, to `allowedWorkspaceFolders`.